**`ccr_agent_proxy_rule_updated` is the only record of a `path_prefixes` edit**

`ccr_agent_proxy_rule_updated` is the sole Activity Feed event recorded when an edit to a Claude Tag Bundle credential changes `path_prefixes` and nothing else. `ccr_agent_proxy_credential_updated` isn't recorded for that edit. The credential event covers other fields, and its `updated_fields` list uses `display_name`, `auth`, and `host_constraint`, the last being the feed's name for `allowed_hosts`. The Claude Tag API is in beta and open to Claude Enterprise organizations only.